# Code review: `run_bash` in the orchestration mode example

Anthropic's orchestration mode example is a Python agent on the Claude API that fans tasks out to parallel subagents. This function executes the commands that arrive through its bash tool.

```python
def run_bash(command: str) -> tuple[str, bool]:
    """Run a shell command and return (output, is_error). No sandbox: example code only."""
    print(f"[bash] {command}", file=sys.stderr)
    without_keys = ["env", "-u", "ANTHROPIC_API_KEY", "-u", "ANTHROPIC_AUTH_TOKEN"]
    try:
        proc = subprocess.run(
            [*without_keys, "bash", "--norc", "-c", command],
            cwd=WORK_DIR,
            capture_output=True,
            text=True,
            errors="replace",
            timeout=BASH_TIMEOUT_SECONDS,
        )
    except subprocess.TimeoutExpired:
        return f"command timed out after {BASH_TIMEOUT_SECONDS}s", True
    output = (proc.stdout + proc.stderr).strip() or "(no output)"
    if len(output) > TOOL_RESULT_MAX_CHARS:
        output = (
            output[:TOOL_RESULT_MAX_CHARS]
            + f"\n(truncated at {TOOL_RESULT_MAX_CHARS} chars)"
        )
    if proc.returncode != 0:
        output = f"(exit code {proc.returncode})\n{output}"
    return output, proc.returncode != 0
```

**Limits: keep.** `BASH_TIMEOUT_SECONDS` is 60 and `TOOL_RESULT_MAX_CHARS` is 8000. Stdout and stderr are joined before the length check, so the cap covers both streams together. A runaway command cannot flood the context window, and the appended note shows that the text was cut.

**Return contract: keep.** Every return statement yields an `(output, is_error)` pair. A timeout produces the "command timed out" message with the flag set. A nonzero status puts `(exit code N)` at the front and also sets the flag. A silent command yields `(no output)` in place of an empty string.

**Credential handling: keep both halves.** The `env -u` arguments remove `ANTHROPIC_API_KEY` and `ANTHROPIC_AUTH_TOKEN` from the command's environment. The `--norc` flag matters too, because `~/.bashrc` could export those variables again, and the flag skips that file.

**Isolation: absent.** The docstring is accurate in saying that there is no sandbox. Each command has the permissions of the process that launched the example, and unsetting two variables does not reduce those permissions.